**Worked Example: A First Session with Google Ads by Markifact**

Consider a marketer who has just added Google Ads by Markifact, Markifact's plugin for Claude, and wants to tidy up an advertising account. The steps below match each need to the part of the plugin described for it.

**Step 1: Learn the workflow.** The marketer does not yet know how the plugin is organized. That need fits the getting-started skill, which is meant for onboarding and workflow guidance. It teaches how to select connections and accounts, how to discover and run marketing operations, and how to work with files in the Markifact plugin.

**Step 2: Look for problems.** Next, the marketer wants to see where money is being lost. The google-ads skill, which works with Google Ads through Markifact, names wasted spend reviews and search term reviews among its uses, alongside reports, account audits and keyword research.

**Step 3: Adjust the account.** After the review, the marketer decides to lower a budget and revise some keywords. Such edits also belong to google-ads, whose uses include changes to budgets, bids, keywords, ad groups and campaigns.

**Step 4: Approve.** According to Markifact, every change waits for the user's approval. By that description, the budget and keyword edits are held until the marketer agrees to them.

**Step 5: Build something new.** Finally, the marketer wants a fresh campaign. Markifact states that its Google Ads MCP, the tool that it credits with the plugin's Google Ads work, builds Search and Performance Max campaigns and responsive search ads. The company says the same MCP manages budgets, bids, keywords and negatives and runs reports and audits.